`examples` and `metrics` are two required arrays that work as a pair in the hillclimb v2 `state.json`, the file from which Claude Platform's eval tooling renders `report.html`. The `examples` array, typed `Example[]`, holds every row in the eval set. The `metrics` array, typed `Metric[]`, defines what each of those examples is graded on.

```ts
metrics:  Metric[],    // required: what each example is graded on
examples: Example[],   // required: every row in the eval set
```